Anthropic's 2025 Economic Index, an analysis of over 3.5 million anonymized Claude conversations, found that 77% of business API usage showed automation patterns. Automation here means that a company hands a complete task to AI rather than using AI as a collaborative assistant. Consumer usage showed these patterns far less often, at around 50%. The 2026 State of AI Agents Report describes the business figure as significantly higher than the consumer one.